A tool sometimes cannot complete what Claude asked for and needs to tell the model so. In the Anthropic Python SDK, the function handles this by raising a dedicated exception, `ToolError`, which is available through `from anthropic.lib.tools import ToolError`.

```py
from anthropic import beta_tool
from anthropic.lib.tools import ToolError

@beta_tool
def take_screenshot(url: str) -> str:
    """Take a screenshot of a URL."""
    if not is_valid_url(url):
        raise ToolError(f"Invalid URL: {url}")
    return capture(url).data
```

Here `is_valid_url` and `capture` stand for the application's own helper functions. Raising an ordinary exception also produces an error for the model, but only as the exception's `repr()` text, and that exception gets logged.